**Log out on a shared computer login**

**Log out**, in the Claude Desktop account menu, is the step each person should take when finishing on a computer login that members of an Enterprise Admin Console organization must share. It lets the next person sign in with their own Claude account. It doesn't delete conversation history, which is kept per computer login and organization, so people sharing the login still see each other's conversations.